**Do I have to pull in a second HTTP library to hit a Claude API path the Rust SDK hasn't wrapped?**

No. The client in the Anthropic Rust SDK (in beta) exposes HTTP methods directly, including `get()`, `post()` and the others, for endpoints that have no dedicated SDK method. Give the method a path, attach a JSON body with `json_body()` if the call needs one, and await the result. This example posts to a placeholder path and reads the reply as a generic JSON `Value`:

```rust
let body = json!({ "name": "my-widget" });
let widget: Value = client.post("/v1/widgets").json_body(&body).await?;
```

Swap `/v1/widgets` and the body for the endpoint and fields you actually need.